**Q: How do I see which use-case exercises the Agent SDK Workshop has, and how do I launch one?**

Those exercises are called breakouts: scenarios in which you assemble an agent from pre-built tools and sub-agents using the Claude Agent SDK for Python. One subcommand handles both jobs. Without an argument, `./workshop breakout` lists the available breakouts. With a name, in the form `./workshop breakout <name>`, it runs that specific breakout:

```bash
./workshop breakout                    # list the breakouts
./workshop breakout customer-support   # run one by name
```

Replace `customer-support` with whichever name you want from the list, such as `sre-agent` or `freeform`. If you are on Windows, put `python` in front, for example `python workshop breakout`.